**Debugging thinking-block failures on Claude Haiku 5.5. My request-building code looks clean. We do route through an internal proxy, but that's just plumbing, surely?**

Don't rule it out. Claude Haiku 5.5 has preserved thinking, so requests that return thinking blocks get a prefix check: `system`, `tools`, and earlier messages must be the same as when each block was produced. Clean application code protects you only if nothing rewrites the request in transit. Whenever a library, proxy, or gateway sits between your app and Claude, compare what that layer sends with what your application handed it. A difference in the system prompt, the tools, an earlier message, or the thinking blocks themselves points to the layer rather than to your own code.